**Got a Python snippet for tracking tool calls per turn across a run?**

With the Anthropic Python SDK, keep the Message objects that `client.messages.create` returns, then run this over them:

```python
messages = []  # fill with Message objects from client.messages.create

tool_call_messages = [
    msg for msg in messages if any(block.type == "tool_use" for block in msg.content)
]
total_tool_calls = sum(
    len([block for block in msg.content if block.type == "tool_use"])
    for msg in tool_call_messages
)
avg_tools_per_message = (
    total_tool_calls / len(tool_call_messages) if tool_call_messages else 0.0
)
print(f"Average tools per message: {avg_tools_per_message}")
```

The first step keeps only the responses in which Claude asked for a tool through a `tool_use` block. The second totals those blocks, and the third divides the total by the number of kept messages, falling back to 0.0 when the list is empty. Expect a value above 1.0 if Claude's parallel tool calls are working.